When d is an integer and d ≥ n/k, writing d ≥ ⌈n/k⌉ sharpens the bound for free, and Anthropic's math-olympiad skill asks for that form in finished proofs. A companion rule covers proof by contradiction, where both ends are marked openly: the false assumption is introduced by "Suppose, for contradiction, that…" and the collision is announced with a line like "We are led to the contradiction 0 > 0." The two rules appear among the style conventions in the skill's reference file `presentation_prompts.md`, lifted from Aletheia samples.